The audit log in your cloud can record each operation Anthropic performs with your customer-managed encryption key (CMEK), the key that wraps Anthropic's data keys. Two cautions apply. With some providers the logging has to be turned on by you, and it is then listed as a setup prerequisite. In AWS CloudTrail, certain entries are errors that are expected.